**Q: A colleague says that for our hosted upload page we should sometimes pick Zoom Scribe's batch mode even when a file is small enough for fast mode. Is that sound?**

Yes, it matches the advice in the `scribe` skill of the partner-built Zoom plugin for Claude. For larger or less predictable media, the skill prefers batch mode, the asynchronous job API of Zoom AI Services Scribe, even when the file is still within fast mode's formal `100 MB` size limit.

Where a hosted UI does use fast mode, the synchronous single-file call, the skill recommends an async request/polling wrapper instead of holding the browser open for the full upstream response. It notes that hosted browser flows can time out before that response returns.